Architects on a design call send each other large drawing files, and they complain that nothing on screen tells them how far along an upload is. Sunniva, who maintains their Windows client, wants to draw a progress bar with a label like "bytes so far of total".

The struct for this in the Zoom Video SDK for Windows is `FileTransferProgress`. The Zoom plugin's Windows API reference defines it with three fields:

```cpp
struct FileTransferProgress {
    unsigned long long transferredSize;
    unsigned long long totalSize;
    float percentage;
};
```

`transferredSize` is the amount moved so far and `totalSize` the whole, both typed `unsigned long long`, so they suit her label. `percentage` is a `float` that can drive the bar. Unlike many structs in the SDK, this one's name has no `ZoomVideoSDK` prefix, which matters when she searches for it.